`LD_LIBRARY_PATH` is the environment variable that holds the library path in the Zoom Video SDK setup for Linux. The fourth and last setup step in the Zoom plugin's Qt5 dependencies guide, in the knowledge-work-plugins repository, appends the SDK library directory to the variable's existing value. In the command, `/path/to/` is a placeholder for the directory's actual location.

```bash
export LD_LIBRARY_PATH=$LD_LIBRARY_PATH:/path/to/lib/zoom_video_sdk
```